A Go developer runs a gardening-advice chatbot whose replies are short, so she keeps the output limit small. After she enabled automatic summarizing of long chats, the bot began forgetting which plants users had mentioned. Her logs show no failed requests.

The output limit is a likely cause. With threshold compaction, the beta Messages API feature (header `compact-2026-01-12`, strategy `compact_20260112`) that summarizes older context at a token threshold, the request's `max_tokens` also caps the summary. A limit that is too low can leave the summary cut off or missing, and the API returns no error when that happens.

The setting is `MaxTokens` in Go and C#, and `maxTokens` in Java and PHP. She should raise it to leave room for a summary. On Claude Opus 5.6, which writes long summaries, that means at least 16,000.